Filling in an environment file for a board-game rules explainer, a developer reaches the line for where the service lives and stalls. Her other Google Cloud services each name a region, and she doesn't know what to enter for Claude Models on Google Cloud (Anthropic managed).

She can leave the line out. The location setting is `global` when unset, and `global` is the value to keep. There are ways to set it: the environment variable `ANTHROPIC_GOOGLE_CLOUD_LOCATION`, or the `--google-cloud-location` flag of `ant`, the command-line tool. If her team prefers every setting spelled out, the explicit form is:

```bash
export ANTHROPIC_GOOGLE_CLOUD_LOCATION="global"
```

The value fills the `locations/global` part of the base URL. It is separate from where inference runs, so US-only inference is requested with `inference_geo: "us"` on each request.